**`BetaPackages`, `BetaManagedAgentsBashToolConfigParams`, and `BetaManagedAgentsGlobToolConfigParams`**

These three beta classes are examples of types whose `type` enum remains in the Claude SDKs for API version `2026-10-21`: `Anthropic\Beta\Environments\BetaPackages` in PHP, `BetaManagedAgentsBashToolConfigParams` in Java v3, and `Anthropic::Beta::BetaManagedAgentsGlobToolConfigParams` in Ruby v2. Their `type` is optional. The upgrade turns a field into a constant and deletes its enum only when the field is required and can hold just one value, so an optional field is outside the change.